**Can a team lead just ask Claude how much our organization is spending, instead of digging through reports? And can they get it per group?**

Yes, where Smart Reports MCP (beta) is turned on for your Claude Enterprise organization. A member whose role is set to "Custom," and whose custom role has the Analytics admin permission at "Can view," can ask Claude about usage and spend across the whole organization. Questions about individual sessions are possible only if an owner allows it.

Per-group answers take one more permission. The role also needs permission to view Identity & Access before Claude can break the answers down by group. Note that Analytics access covers the entire organization's usage and spend, so the team lead will be able to ask about more than their own team.